**Q: We're on a Team plan and set Claude Tag to members only. That locks out partner companies in our Slack Connect channels, yes?**

Not always. With `Who can tag Claude` set to `Only members of your organization`, only Slack users who have connected a Claude account in your organization can use Claude Tag, which is Claude working in your Slack. On a Team plan, however, people from another company can sometimes still use it in a Slack Connect channel. To stop Claude Tag answering there, set `How should Claude work in channels with guests` to `Restrict`.

On Enterprise, the restrictive option is called `Only roles with Claude Tag access`. Users need a connected Claude account in the organization, and their role must also grant Claude Tag access.